Claude Models on Google Cloud (Google managed) reads a user profile ID, the identifier of the end customer behind a request, from the `anthropic-user-profile-id` header. If that ID is malformed, the platform rejects the request with a `400`. Passing this check shows little about ownership: a successful response on this platform doesn't confirm that the ID matches one of your user profiles.